Claude for Outlook, the add-in that brings Claude into the Outlook inbox and calendar, has not been tested by Anthropic with Outlook 2021 or Outlook 2024 perpetual or volume-licensed editions, including Office LTSC. Microsoft ended support for Office 2021 and Office LTSC 2021 on October 13, 2026. These untested editions differ from the 2016 and 2019 perpetual or volume-licensed editions, which are not supported.